Among its writing style rules, the `/draft-response` skill in Anthropic's customer-support plugin tells Claude to put specific dates and times in replies to customers and to avoid relative terms. Its example contrasts two phrasings of a timeline: a draft should say "by Friday January 24" and should not say "in a few days".